# Decision guide: your database and the move to self-hosted Claude Managed Agents 0.20.0

Answer each question for your deployment of self-hosted Claude Managed Agents before you upgrade from 0.18.0 or earlier to 0.20.0.

**Do servers connect through PgBouncer in transaction mode?**
PgBouncer is a connection pooler, and Azure's built-in one counts. If the answer is yes, change how your servers connect before you upgrade. The risk of waiting is that sessions can end permanently.

**Did you write any connection strings yourself?**
If so, check them for forms that prevent the server from starting. The same strings need the password check that follows.

**Which protection should a password-based string carry?**
An impostor host can collect your database password, so each string that uses a password needs one of two options.

| Option | When it works |
| --- | --- |
| `require_auth=scram-sha-256` | Only when the database and any pooler support SCRAM authentication |
| `sslmode=verify-full` | The option to use when SCRAM support is missing from the database or the pooler |

On Docker Compose, the stack's own connection string needs no change.

**Did you archive vaults or credentials on a release before 0.20.0?**
If yes, delete them. Archiving on those releases can leave their secrets in the database or in your secret manager. Timing is flexible here, and you can delete them before or after the upgrade.

**Do you plan to keep skills in a bucket?**
The `skills.store` setting does that, but it affects which releases can use your database. Once your servers have run with it, 0.18.0 and earlier don't start on that database. If a rollback is still possible in your plans, wait. Turn it on only when you're sure that you'll keep 0.20.0.